**First day on the project: which commands set up auth on a dev machine?**

*Just cloned our repo. It calls Claude Models on Google Cloud (Anthropic managed) and the README says nothing about signing in.*

Two gcloud commands cover it:

```bash
gcloud auth application-default login
gcloud auth application-default print-access-token
```

The first sets up Application Default Credentials (ADC), the Google mechanism from which the SDK client for this offering gets its access token during local development. The second checks that ADC works by printing an access token. There's no need to save what it prints, because these tokens are short-lived. You also have no API key to request, since Claude Models on Google Cloud (Anthropic managed) doesn't use them. The gateway still checks IAM permissions separately, so your account needs a suitable IAM role.